**How do I get everything that already happened in a Managed Agents session?**

*I opened a stream on an existing session and only saw new activity. Where is the earlier history? I'm using Python.*

A stream in Claude Managed Agents (beta) delivers only the events emitted after it opens, so earlier activity never appears there. To retrieve the full event history, call the list method with the session ID and loop over `events.data`:

```python
events = client.beta.sessions.events.list(session.id)
for event in events.data:
    print(f"[{event.type}] {event.processed_at}")
```

Each item carries fields such as `type` and `processed_at`, and this loop prints both. The `type` value is a string in the `{domain}.{action}` form, for example `user.message` or `agent.message`. Here `client` is your Python SDK client and `session` is the session you want to review.